A team with one service on adaptive thinking and another on extended thinking can add streamed status lines to both, provided that each runs a Claude 4 or later model. Neither thinking mode is excluded. The beta Messages API feature that supplies the lines is thinking titles, requested by streaming with `display` set to `"titles"` and sending `thinking-display-titles-2026-12-01`. One exception applies on Amazon Bedrock, where the `bedrock-runtime` endpoint might reject the header with a 400 error for Claude 4.6 and earlier models.